Before adding the Anthropic-operated Claude API on Google Cloud to a Go codebase, check which module path its Anthropic imports already use, because combining two paths breaks compilation. A codebase on bare `github.com/anthropics/anthropic-sdk-go` needs v1.83.0 or later and this import:

```go
import "github.com/anthropics/anthropic-sdk-go/googlecloud"
```

Otherwise, fetch `github.com/anthropics/anthropic-sdk-go/v2` with `go get` and import `github.com/anthropics/anthropic-sdk-go/v2/googlecloud`. Either way, `googlecloud.NewClient(ctx, googlecloud.ClientConfig{})` returns an error value alongside `*googlecloud.Client`, the beta Go client for Claude Models on Google Cloud (Anthropic managed).